A new hire inherits a genealogy research assistant and finds a dated string, `compact-2026-01-12`, attached to each Claude Messages API call. Nobody left a comment, and he wonders whether it is leftover clutter to delete.

The string is a beta header. On the Claude API, beta headers open up experimental features and new model capabilities ahead of their inclusion in the standard API. This one is required for threshold compaction, which summarizes older conversation context automatically once input tokens reach a trigger, 150,000 by default. That suits the assistant's long family-tree sessions.

He should keep the header on any request whose `context_management.edits` contains a `compact_20260112` edit. The header grants access to the beta feature, and the edit is how an individual request opts in to it.